**Q: We already have the Claude GitHub App installed, so why does Claude never approve pull requests that `claude[bot]` opens?**

Those pull requests need a second app, the Claude Approvals GitHub App. Without it, their Claude Approvals check can pass with the title **Passed; no approval from Claude**. Setup has two steps:

1. **Install**: an owner of your GitHub organization installs the app on the repository from https://github.com/apps/claude-approvals/installations/new.
2. **Link**: an Owner or Claude Ship admin who also owns the GitHub organization links the app to your Claude organization at https://claude.ai/settings/claude-approvals/github/finish.

If that person can't link the app, contact Anthropic support at https://support.claude.com.